A QA engineer worries that her team's deploy command might go on to build even when tests break. She wants it to pause and let a person decide.

The Graceful Failure pattern, found in the advanced-workflows reference of the command-development skill in Anthropic's plugin-dev plugin (claude-plugins-official repository), structures a Claude Code slash command that way. It runs the tests with bash execution, the !` syntax, and checks the exit status:

```markdown
## Step 1: Tests
!`npm test`

if [ $? -ne 0 ]; then
  ERROR: Tests failed

  Options:
  1. Fix tests and retry
  2. Skip tests (NOT recommended)
  3. Abort deployment

  [Wait for user input before continuing]
fi

## Step 2: Build
[Continue only if Step 1 succeeded]
```

When tests fail, the command reports the error, offers three options and waits for the user's answer. Skipping tests is available but marked NOT recommended, and the build step continues only if the test step succeeded.